**Making Claude's GitLab merge requests follow team conventions**

A team that wants Claude's changes to match its coding standards, respect its security requirements and keep to its project conventions can write those rules down in the repository. Claude Code for GitLab CI/CD, currently in beta, picks them up during runs and follows them. The place for these rules is a file at the repository root named `CLAUDE.md`. The resulting merge requests should still be reviewed like those of any other contributor.